**Q: I masked my `gh` hosts file in Claude Code and now requests go out with the placeholder. What did I miss?**

Probably the proxy setting. The real value is substituted only by the sandbox proxy, so a `mask` entry in `sandbox.credentials.files` needs `sandbox.network.tlsTerminate`. On plain-HTTP test networks, `allowPlaintextInject` is the alternative.

```json
{
  "sandbox": {
    "credentials": {
      "files": [
        { "path": "~/.pgpass", "mode": "deny" },
        { "path": "~/.config/gh/hosts.yml", "mode": "mask", "injectHosts": ["api.github.com"] }
      ]
    },
    "network": {
      "tlsTerminate": {},
      "allowedDomains": ["api.github.com"]
    }
  }
}
```

This configuration hides the PostgreSQL password file, masks the `gh` hosts file, and puts the real value into requests bound for `api.github.com`. Also check the location and platform: `mask` entries are dropped from project and local settings, and on macOS a masked file is unreadable in the sandbox.